**Q: I'm moving a ratio query from BigQuery to Snowflake. I assume Snowflake's `DIV0` does the same thing as `SAFE_DIVIDE`, so I can swap one for the other?**

No, the two return different values according to the SQL dialect reference in the data-context-extractor skill from Anthropic's data plugin. BigQuery's `SAFE_DIVIDE(a, b)` returns NULL instead of an error, whereas Snowflake's `DIV0(a, b)` returns 0. The reference also lists Snowflake's `DIV0NULL(a, b)` and says that it returns NULL.

For safe division in the remaining dialects, it gives:

```
Databricks/Spark SQL   TRY_DIVIDE(a, b)          or   a / NULLIF(b, 0)
PostgreSQL/Redshift    a / NULLIF(b, 0)
MySQL                  IF(b = 0, NULL, a / b)    or   a / NULLIF(b, 0)
```

The MySQL approach is described as manual, and the `a / NULLIF(b, 0)` pattern appears for all three of those dialects.